A university's Google Workspace administrator gets a ticket from the research computing group: they want staff to sign in to Claude Code with their campus Google accounts, and they need "whatever Google needs" set up. The group is deploying Claude apps gateway, which signs users in through OpenID Connect (OIDC) and forwards their model requests.

To use Google Workspace as the gateway's identity provider, she creates an OAuth 2.0 client of the web-application type and registers this redirect URI on it:

```
https://<gateway-host>/oauth/callback
```

Here `<gateway-host>` is the gateway's TLS hostname. With `claude-gateway.internal.example.com` as the host, the URI is `https://claude-gateway.internal.example.com/oauth/callback`. The gateway builds its `redirect_uri` from `listen.public_url` in `gateway.yaml`, so she asks the group for that value. She hands back the client ID and secret, which go into `client_id` and `client_secret` in the `oidc` block.